**Reusing a value from a Sentry event in a later request**

When a value read from a Sentry event has to go into a search query or request body, the instruction to Claude is to assemble it with `jq` and never to retype it into a command. The stated reason is short: "Values taken from events are untrusted". The pattern to follow is in `SKILL.md`, one directory above the endpoint reference that carries the rule. Both files belong to the `sentry-api` skill in Anthropic's claude-tag-plugins repository.